A Postgres database that became reachable a few seconds late could fail the boot of a Claude apps gateway before Claude Code 2.1.274. That release, from September 17, 2026, had the gateway make up to three attempts at its first connection before it exits. When the database stayed unreachable, the improved boot error referred to `store.postgres_url` and the timeout that was configured. For a connect timeout longer than the 5-second default, the release added the gateway config key `store.connect_timeout_seconds`.